Did your Amazon S3 bucket pass its latest check, and when did that check run? For customer-owned storage in the Enterprise Frontier Safeguards beta, the Admin API answers both questions when `status.type`, the bucket's lifecycle stage, is `available`, `active`, or `draining`. The time is in `last_checked_at` and the outcome is in `healthy`, both within `status`. An `active` or `available` bucket with a `false` outcome is displayed as **Failed last check** in the Claude Console.